**What should my tests expect from a `ConnectError`?**

*Unit-testing the Linked billing refresher in Python. I mock `httpx2.post` to fail on connect. One expected outcome?*

You need two tests, because the sample for Linked billing (Claude Platform OAuth, in beta) reacts according to which request failed. On the first request, the refresh token was never sent, so the original tokens are saved back, which lifts the hold (the mark that blocks resending), and the exception is re-raised:

```python
except (httpx2.ConnectError, httpx2.ConnectTimeout):
    save_tokens(connection_id, tokens)
    raise
```

You can try that refresh again later. For the other test, return a `500` first and fail the connect on the second request. The hold must stay and `RefreshOnHoldError` must be raised with "Two refreshes got no answer.", because the first request might have worked.